Marisol runs sales at a small software firm and spends her mornings copying names between spreadsheets, hunting for work email addresses, and checking whether any of her target companies just raised money. She wants one tool inside Claude that handles this legwork.

Deepline, a plugin listed in the Claude marketplace, is built for that job. Its listing says it finds prospects, enriches work contacts and automates GTM workflows, where GTM stands for go-to-market, the work of reaching and selling to customers. It also tracks account signals, meaning events at companies such as hiring, funding and company news. To start, Marisol would open the Deepline page on claude.com and use its "Add to Claude" link, which opens in a new tab.